**Briefing for a finance partner: Claude prices and Claude Managed Agents caps**

Two different things govern what our agents cost: the published rate per million tokens (MTok) and the cap we place on each session.

*Rates.* Claude Opus 5 (`claude-opus-5`) launched on July 24, 2026, at $5 / $25 USD per MTok. Claude Opus 4.8 had the same price, so the move to a model described as a step-change improvement left the rate unchanged. It was released on the Claude API, Claude in Microsoft Foundry, Claude Models on Google Cloud (Google managed), Claude Platform on AWS, and Claude in Amazon Bedrock.

Any forecast that raised Claude Sonnet 5 to $3 / $15 USD per MTok from September 1, 2026, needs correcting. Anthropic withdrew that increase on August 10, 2026, and the introductory $2 / $10 USD per MTok became the standard price.

*Caps.* Since August 7, 2026, a Claude Managed Agents session can have a budget, which is a hard limit on spend calculated at public list rates. Read the amounts as cents: "500" is $5, and "2000" is $20. A session at its limit pauses with the stop reason `budget_reached` and makes no new model requests until someone changes or removes the budget.

*Deployments.* A deployment, which starts sessions, takes the same kind of budget and applies it to each session it starts. If a deployment with a budget of "500" starts eight sessions, every one of them gets its own $5 cap, so plan for eight such caps.